An agent in Claude Managed Agents may need an API key or token over many sessions, and saving it in a memory store, the public beta cross-session text storage, can look convenient. That choice is unsafe: stored memories persist and are handed back word for word, so each subsequent session mounting the store would receive the secret in its context. The right home for keys, tokens and other credentials is a vault credential of the `environment_variable` type.